**Q: I've run plenty of analyses in Claude Science, but I'd like a heads-up before Claude picks up a tool it hasn't used or goes to some website. Is there an option for that?**

Use **Manual**. It's one of two choices for the permission setting in the message box, which governs how independently Claude works in Claude Science. With Manual selected, Claude asks you in exactly the cases you named: before it uses a new tool and before it opens a new site. The alternative, **Auto**, has Claude continue without checking in at each step while automated safety checks run before most actions. Manual takes effect for the conversation as a whole, and you can change back to Auto whenever you want.